Autocomplete in the editor shows nothing useful when a developer of a spreadsheet formula helper looks for a way to make Claude Sonnet 4.6 reason before answering. He is calling Claude with the OpenAI Python SDK and considers abandoning it for hand-built HTTP requests.

He can keep the SDK. It has no `thinking` parameter, so with Anthropic's OpenAI SDK compatibility layer the setting travels as an extra field in the request body, passed in Python through `extra_body`:

```python
import os

from openai import OpenAI

client = OpenAI(
    api_key=os.environ.get("ANTHROPIC_API_KEY"),
    base_url="https://api.anthropic.com/v1/",
)

response = client.chat.completions.create(
    model="claude-sonnet-4-6",
    messages=[{"role": "user", "content": "Who are you?"}],
    extra_body={"thinking": {"type": "enabled", "budget_tokens": 2000}},
)
```

The value of `budget_tokens` must be at least 1,024 and lower than `max_tokens` or `max_completion_tokens`, whichever is set. Claude 5 and later models and Claude Mythos Preview think by default, so their requests omit the field.